Workflow-based skill organization means that each skill in a Claude Code plugin covers a complete workflow. The `component-patterns.md` reference in the plugin-structure skill recommends it for multi-step processes, company-specific workflows and process automation. Its example has three skills, `code-review-workflow`, `deployment-workflow` and `testing-workflow`, each with a `SKILL.md`. The deployment skill also carries scripts:

```
skills/deployment-workflow/SKILL.md
skills/deployment-workflow/scripts/pre-deploy.sh
skills/deployment-workflow/scripts/post-deploy.sh
```